**Q: We've been building a Zoom integration that works at the user level, and a teammate told me the account ID is the extra setting we need, with no callback URL involved. Is that right?**

No. According to the REST API environment variables reference in the Zoom plugin (`partner-built/zoom-plugin` in Anthropic's knowledge-work-plugins repository), user-level integrations require the authorization code flow and `ZOOM_REDIRECT_URI`. That variable holds the authorization callback URL, and the reference marks it as required in User OAuth mode. Look for it in Zoom Marketplace -> OAuth redirect/allow list. The key your teammate mentioned, `ZOOM_ACCOUNT_ID`, belongs to Server-to-Server OAuth mode and is meant for server-to-server service integrations.